One support desk may sort incoming messages by how pressing they are, another by the specialist skills they demand, and a third by issue type, such as order tracking versus refunds. In each case the categories exist before any ticket arrives, and Claude reads the ticket's content to decide which one applies. Other relevant factors can define the categories too. On the Claude API, this use of classification is called ticket routing.